**What to gather before a vendor review**

Three pieces of information set up a vendor evaluation: who the vendor is, what kind of decision is at hand, and the supporting material. The decision is one of a new evaluation, a renewal or a comparison, and the material might be pricing, contract terms, the vendor's proposal or data on current performance. These are the inputs requested under "What I Need From You" by the `/vendor-review` skill in Anthropic's Operations plugin (anthropics/knowledge-work-plugins).